The beta tunnel steps in Claude Enterprise apply to any research preview MCP tunnel whose banner reads "This is a beta tunnel", and they come into play when a Tunnels API key could be exposed. An Owner revokes the active Tunnels API keys, removes the custom connectors that point at the tunnel domain, and archives the tunnel, and the Anthropic account team is contacted. Archiving is permanent. Once such tunnels have been handled, the response to the exposed key continues with a check of each tunnel.